Training plans in a marathon coaching app are supposed to cover sixteen weeks. A runner reports one that stops at week nine, although the input passed the tool's schema check without complaint.

The `save_plan` tool uses `eager_input_streaming: true` on streamed Claude API requests. A response can stop while a `tool_use` block is still being written, and the truncated input usually parses as a valid partial object. Nine weeks of text in a string field is still a string, so the schema had nothing to reject.

What catches this is the response's `stop_reason`. Any value other than `tool_use` can cut a tool call off mid-input, so the app gates execution on it:

```python
message = stream.get_final_message()
if message.stop_reason == "tool_use":
    run_tools(message)  # the app's own function
```

Schema validation remains necessary alongside this check, since it covers malformed JSON that the model emitted.